App Attest identifies an app, not a person. When a Swift app authenticates to Claude with `.appAttest` in the beta Claude for Foundation Models package, the access tokens that Anthropic issues carry no end-user identity. They establish that a genuine build of your registered app is calling and say nothing about who is holding the device. Any logic that depends on the individual user is yours to handle in the app.